A key rotation that falls between a backup and its restore leaves a self-hosted Claude Managed Agents server needing two encryption keys at startup: the newest one and the one in use on the server at backup time. Both belong in the server's Secret or its `.env` file. Put the backup-time key in `CMA_STORE__CREDENTIALS_ENCRYPTION_KEYS_RETIRING`, and put the newest key in `CMA_STORE__CREDENTIALS_ENCRYPTION_KEY`. This requirement applies only when the encryption key has been rotated since the backup.